Building a research agent that stays on, say, twenty documentation sites starts with writing those sites as ASCII domains, with no path on any domain meant for page fetching. Twenty fits well under the limit of 64 per list. The list then goes in `allowed_domains` on the agent toolset's `web_search` and `web_fetch` entries; `blocked_domains` serves the opposite need of keeping sites out. Because this is Claude Managed Agents, which is in Beta for the feature, the `managed-agents-2026-04-01` beta header is also required.